Your trusted organizations, in Claude Managed Agents (beta), are other organizations whose access tokens and API keys work in your sandboxes just as those of the session's organization do. The session's organization is the one that runs the session, and it keeps this list. Use the list when sandbox code has to use another organization's credentials and the Claude API call can't be moved out. The risk is data exposure, since malicious code in a sandbox can send your data to a trusted organization. Add an organization only if you trust it with everything in your sandboxes.